**Q: If I run the clinical-trial-protocol skill from Anthropic's healthcare repo, does Claude get to decide how the protocol is organized?**

No. In the anthropics/healthcare GitHub repository, the skill's protocol foundation step (Step 2, `02-protocol-foundation.md`) tells Claude to use a fixed table of contents exactly. It opens with a Statement of Compliance, followed by 11 numbered sections:

1. Protocol Summary
2. Introduction
3. Objectives and Endpoints
4. Study Design
5. Study Population
6. Study Intervention
7. Study Intervention Discontinuation and Participant Discontinuation/Withdrawal
8. Study Assessments and Procedures
9. Statistical Considerations
10. Supporting Documentation and Operational Considerations
11. References

Step 2 itself writes the title page and Sections 1-6, but the table of contents that it inserts lists the whole protocol.